**Three Trust Levels for Bulk-Review Output, Compared**

Anthropic's claude-for-legal repository contains a corporate-legal plugin whose ai-tool-handoff skill notices when Luminance, Kira or a similar bulk-review tool is in use and sends high-volume clause extraction to it. When results return, the skill performs quality assurance (QA) at a trust level, a setting stored in `~/.claude/plugins/config/claude-for-legal/corporate-legal/CLAUDE.md`. The three levels differ in how many of the flagged documents get read against the tool's output.

| Trust level | What is read | What happens next |
|---|---|---|
| "Use as-is" | No sample is checked | Output is ingested directly into diligence findings |
| "Spot-check X%" | A random X% of flagged documents | The batch is accepted, or the sample is widened |
| "Full human review of flagged" | Every flagged document | The tool serves to narrow the set that a human reads |

"Use as-is" carries a condition. It applies only if the practice CLAUDE.md actually specifies it, and the skill describes it as rare.

Under "Spot-check X%", each sampled document is opened, and its actual clause is read and compared with what the tool extracted. A low error rate means the batch is accepted. Errors in the sample mean the sample gets larger.

"Full human review of flagged" asks the most of the team, but the tool still saves time. The skill illustrates this with 500 documents that the tool narrows to 80 containing change-of-control clauses. A human reads all 80 and is spared the 420 clean ones.